A developer working with Zoom Smart Embed needs to know which messages initialize and command it, which events it emits, how fields such as `callId` and `event.id` behave, and how to handle events securely. The partner-built Zoom plugin for Claude, kept in Anthropic's knowledge-work-plugins repository on GitHub, collects those four topics in one reference file of its phone skill. That file is titled Smart Embed Event Contract.